**Do I have to write my own tool loop when streaming in Go?**

My understanding is that streaming Claude with tools means assembling every message from events and dispatching the tool calls by hand. Is that the only way in the Anthropic Go SDK?

**Answer:** It isn't. The Go SDK has a streaming tool runner, in beta, that builds each message and runs that message's tool calls for you. You create it with `client.Beta.Messages.NewToolRunnerStreaming`:

```go
runner := client.Beta.Messages.NewToolRunnerStreaming(tools, anthropic.BetaToolRunnerParams{BetaMessageNewParams: params, MaxIterations: 5})
```

The runner takes your tools as a `[]anthropic.BetaTool` and the request as a `BetaMessageNewParams`. You still see the events as they stream, by ranging over `runner.AllStreaming(ctx)`, and you can call `runner.LastMessage()` afterwards for the last message. Message assembly and tool execution are left to the runner.